**Q: Tier 3 MCP SDK. What guarantees do I get?**

The tier itself requires none of the usual ones. Tier 3 (Experimental) in the Model Context Protocol (MCP) SDK tier system is for experimental, partially implemented or specialized SDKs. It sets no minimum conformance test pass rate and no timeline commitment for adding new protocol features. Issue triage and critical bug resolution have no requirement, and documentation has no minimum. A Tier 3 SDK also doesn't need a stable release, a dependency update policy or a roadmap. Commitments in each of those areas begin at Tier 2.